A member can do three things with an external email invitation to an artifact, and the Claude Compliance API lists that member as the actor each time. Adjusting the access level, before or after acceptance, produces `claude_artifact_invite_role_updated`. Withdrawing the invitation, which takes away whatever access it gave, produces `claude_artifact_invite_revoked`. Sending it to an address outside the organization, for the first time or again, produces `claude_artifact_invite_created`. These appear in `GET /v1/compliance/activities`.